**`sshHostAllowlist` in Claude Code managed settings can be outranked**

`sshHostAllowlist`, the list of hosts allowed for Claude Desktop's SSH remote sessions, isn't guaranteed to apply when it lives in Claude Code's managed settings. As long as no Claude Desktop managed profile governs the device's configuration, the user picks the configuration that the app uses. That choice can bring in a list from another organization's admin console, or from a bootstrap server that your organization doesn't operate, and such a list can take priority.